**Account-wide failures that halt sign-in to the Claude Office add-in**

A 401 status, a budget limit, and a server error are examples of failures that apply to an entire account. If a test request from Claude for M365 hits one of them and none of the models listed by the LLM gateway works, the user gets an error and sign-in ends. Sign-in also ends in an error when the model list request, `GET /v1/models`, fails, and typing in a model ID is then not possible. Both behaviors belong to gateways set to `gateway_api_format: anthropic`.